Renée asked Claude to look at her spending using the accounts she linked in Personal Finance, and Claude produced a tidy chart. A friend trying to build a budget asks how she phrased her questions, and Renée considers sending the whole conversation so the friend can copy her approach.

A public link (Free, Pro, Max, and Ultra plans) would let the friend view a snapshot of the chat, but it would reveal more than phrasing. When Claude used linked accounts in Personal Finance, anyone with the link can see any figures from those accounts that appear in the user's messages and in Claude's responses. A chart or artifact that Claude made is visible too, figures included.

Before sharing, Renée should reread the chat and the chart, because whoever holds the link will see those numbers.